Viewing a file with the `text_editor_20250728` version of the Claude Messages API text editor tool shows the whole file by default. To show no more than a chosen number of characters, for example 5,000, a request adds `max_characters` to that tool's entry in `tools`. The smallest permitted number is 1, and null is also a valid value. Of the three text editor versions, only `text_editor_20250728` lists this option; `text_editor_20250124` and `text_editor_20250429` don't.

```json
"tools": [
  {"type": "text_editor_20250728", "name": "str_replace_based_edit_tool", "max_characters": 5000}
]
```